"We spend thousands of tokens describing our functions before the user has typed a word," a backend lead at a logistics startup tells her team. Their Claude agent receives every function description upfront, which leaves less of the context window, the text Claude can consider at once, for shipment data.

The tool search pattern targets this overhead. According to the Claude Cookbook recipe "Tool search with embeddings" (November 24, 2025), it reduces initial context from thousands of tokens (19+ tool definitions) to the single `tool_search` definition, cutting context usage by 90%+.

The design works on demand. Claude starts with only `tool_search`, the team's code runs a semantic search over the tool library when Claude calls it, and the matching definitions come back in the tool result. The recipe implements this with the Anthropic Python SDK and the beta header `anthropic-beta: advanced-tool-use-2025-11-20`, which enables tool definitions in tool results.